Writing a startup self-test for a pharmacy chain's shelf-label generator, a developer needs to know which fields its machine identity token must contain before the service offers it to the Claude API.

The token is a JWT-SVID, the signed JSON Web Token form of a SPIFFE workload identity. For Anthropic's Workload Identity Federation, four claims belong in the self-test:

- `sub` holds the workload's SPIFFE ID, as the JWT-SVID spec defines.
- `aud` is supplied by the caller when it fetches the token, and for Anthropic it is `https://api.anthropic.com`.
- `iss` is required by Anthropic.
- `iat` is required by Anthropic as well.

The last two deserve the most attention, because the JWT-SVID spec mandates neither one. A token can follow the spec and still lack them, so the SPIFFE implementation has to be configured to populate both `iss` and `iat`.